`offline_access` stands apart from the other three scopes of signing in with Claude (beta) because a newly created sign-in app doesn't have it turned on. Such an app begins with `openid`, `email` and `profile` enabled. Before requesting `offline_access`, the developer opens the app's **Permissions** tab and turns on **Offline access**. The scope then gives the app a refresh token that represents the other scopes requested alongside it, for example `openid` and `email` in this `scope` value:

```text
openid email offline_access
```